"I asked for 60 columns and it keeps coming out narrower," a plugin author complains after testing her Claude Code mod on a colleague's machine. Her call looks right:

```javascript
await $.ui.open({ id: 'metrics', columns: 60 })
```

One explanation is that the colleague once resized a pane (a mod's sidebar beside the transcript). After a user has resized a pane in that position, whether in the current session or an earlier one, Claude Code opens panes there at the width the user chose and sets aside the `columns` value.

The user's width has the same ceiling as `columns`: no more than 45% of the terminal's width. So the author should treat `columns` as a request and draw content that works at whatever width the pane receives.